# Design note: authentication-related releases of the Anthropic C# SDK's Bedrock package

This note lists the Anthropic.Bedrock releases that a C# team should know when it designs how its application authenticates, plus one release that added organization endpoints.

**The Bedrock Mantle client.** Version 0.2.0 (2026-04-07) created a client named Bedrock Mantle. One week later, 0.4.0 (2026-04-14) changed the Mantle client to use an auth header. A design that assumes the auth header behavior needs 0.4.0 as its baseline, because the releases in which the Mantle client first existed came before that change.

**Additional client authentication features.** On 2026-05-05, version 0.7.0 added three features to the client: Workload Identity Federation, interactive OAuth, and auth profiles.

**Organization API.** Support for Organization API endpoints was added in 0.13.0 (2026-08-26). Tooling that calls those endpoints through this package should set 0.13.0 as its starting version.

**Custom credentials and request signing.** A team that writes its own `IAnthropicBedrockCredentials` is exposed to a change in 1.1.2 (2026-12-09). That release lowered memory allocation for large image and PDF requests, and request bodies ceased to write `+`, `<`, `>`, `&`, `'`, backticks and most non-ASCII text as `\uXXXX` escapes. The JSON carries the same meaning as before, yet the credentials implementation now sees non-ASCII UTF-8 bytes. Hashing the body as ASCII text gives a wrong signature for requests that hold such characters.

**Design rule.** A custom `IAnthropicBedrockCredentials` used with 1.1.2 or later must not assume that the request body is ASCII.